Bringing compensation data into a Claude conversation is the purpose of the Ravio MCP, which links Claude to the compensation data held by Ravio. In the Claude marketplace this integration appears under the name Ravio. Its one-line description there reads "Compensation data you can trust, directly in Claude", and the listing addresses the product to People and Reward teams.